Creating a calendar event, adding a comment and creating a quote in the Trussi roofing CRM from a Claude chat each match a named tool: `trussi_create_calendar_event`, `trussi_create_comment` and `trussi_create_quote`. All three names begin with the prefix `trussi_create_`. They are the create tools shown in the Claude marketplace listing for the Trussi AI plugin, where actions are taken within the user's permissions.